**Skills exist on disk but the agent runs from the wrong directory**

Skill files can be in place and still go undiscovered when a Claude Agent SDK session starts from the wrong location. The search for `.claude/skills/` begins in the working directory and climbs through each parent until it reaches the repository root. The working directory therefore has to be the folder that holds `.claude/skills/`, or a folder beneath it in the same repository.

```typescript
const options = {
  cwd: "/path/to/project", // .claude/skills/ here or in a parent directory
  settingSources: ["user", "project"],
  skills: "all"
};
```

Both the TypeScript and Python SDKs call this option `cwd`.